Code that works but feels complex, code that has just passed review, and code freshly written or modified are all candidates for simplification. The aim is better structure and maintainability with functionality preserved, which means examining clarity and readability, needless nesting and complexity, redundant code and abstractions, overly compact or clever code, and consistency with project standards. Anthropic's PR Review Toolkit plugin provides an agent for this, `code-simplifier`, triggered by requests like "Simplify this code".